The final response of a Claude Messages API tool loop arrives after the tool result is sent. It holds the answer in a `text` content block and reports `stop_reason: "end_turn"`. It also includes `id`, `role` set to `assistant`, `model`, and `usage` with `input_tokens` and `output_tokens`, as in this `claude-opus-5-6` example.

```json
{
  "id": "msg_018gCsTGsXkYJVqYPxTgDHBU",
  "role": "assistant",
  "content": [{ "type": "text", "text": "Bring a windbreaker, sunglasses, and water." }],
  "model": "claude-opus-5-6",
  "stop_reason": "end_turn",
  "usage": { "input_tokens": 720, "output_tokens": 41 }
}
```